# Worked example: one Claude Code session, three tasks

A developer has spent the morning in Claude Code tracking down an authentication bug. Claude has read several source files and run tests, and the conversation is long.

**Measuring.** She works in fullscreen mode, so she can see usage file by file:

```
/context all
```

The per-file list shows which files are taking up room in the context window.

**Letting it run is safe.** If she did nothing, the session would not end. Claude Code compacts automatically as it nears the auto-compact window, the fill level at which it swaps the conversation for a structured summary, exactly as a manual `/compact` does. The drawback is that the automatic pass has to guess which details matter.

**Steering the summary.** Her next task is a long one: extending the fix across related modules. Before starting it, she compacts with instructions:

```
/compact focus on the auth bug fix
```

The resulting summary preserves the topic she chose. She then describes the new task and Claude continues with more room.

**Changing subject.** After lunch she turns to a build script that has no connection to authentication. A summary of the bug would not help here, so she runs:

```
/clear
```

Carrying the morning's conversation forward would have cost tokens on every message and crowded out the files that the build script work requires.